**Verifying why Claude Tag replies the way it does**

Two checks help when you're unsure what governs Claude Tag's replies in a Slack channel. If you told Claude something about when to respond and want to know whether it saved the instruction, ask `@Claude what do you remember about responding in this channel?`. If you want the channel's actual option, such as mention-only or automatic replies, open its Configure page and look under **How Claude participates**.